Blind tests against Fable 5 led one customer's speaker to prefer a newer model's writing and output. Writing was what stood out most to that speaker: it read as clearer and more meaningful, and it kept closer to the company's writing guidance. The newer model was Claude Fable 5.1, and the remarks come from the testimonial mentioning Canva Code on Anthropic's Claude Platform page.